The federation rule workspace endpoints in the Claude API's beta organization reference consist of three operations. Add Federation Rule Workspace uses `POST`, List Federation Rule Workspaces uses `GET`, and Remove Federation Rule Workspace uses `DELETE`. Each path begins with `/v1/organizations/federation_rules/{federation_rule_id}/workspaces`, and the remove operation appends `/{workspace_id}` to that base. All three accept only an OAuth access token carrying the `org:admin` scope.